**Review feed goes quiet while the product keeps running**

A team running an in-app help assistant for accounting software on Claude Platform on AWS notices that no new readable conversation copies or safety records have arrived in their bucket since morning. The developer on duty fears that customer requests are about to be cut off.

In Enterprise Frontier Safeguards (EFS, in beta), those items are Transcripts (readable prompts and responses) and Safety Cases, part of Safety Correspondence. While Anthropic can't write to the storage that holds them, the team receives neither there. On Claude Platform and Claude Platform on AWS, a failure of this storage alone doesn't block requests.

The word "alone" matters. He should check whether writes of Sealed Safety Data, the encrypted category, are failing too, because then Anthropic might refuse requests after a grace period of up to 24 hours.